The owner of a recipe app has decided to charge readers once a month for premium recipes. His contractor, working in Claude Code, needs to define that item in the app's purchase backend.

With the RevenueCat plugin for Claude Code, the `/rc:create-product` command guides a user through creating a product. It handles three kinds: subscriptions, consumables, and one-time purchases. The owner's plan is a subscription billed monthly, so the contractor runs:

```
/rc:create-product subscription monthly
```

That prompt creates a monthly subscription. If the owner later wants to sell a consumable or a single one-time purchase alongside it, `/rc:create-product` is also the command that guides the creation of those.